Hana runs a freelance data consultancy and has added a governance plugin to Claude Code. At the end of a long week she wants a summary of how her agent has been governed, and she wonders what to type to get one.

Her plugin is Sosa Governor, which includes a skill named sosa-governor. The marketplace listing describes that skill as being for on-demand governance audits, compliance checks, and reporting, meaning it is meant to run when the user asks. The skill's description says to use it when the user says phrases such as these:

```
run SOSA audit
check compliance
show trust scores
SOSA report
```

SOSA stands for Supervised, Orchestrated, Secured, Agents. Since Hana wants a summary, she types "SOSA report". If she wanted an audit instead, "run SOSA audit" is the matching phrase.